# Troubleshooting: an installed Claude Code mod seems inactive

**Symptom.** You installed a mod (a plugin whose event handlers run inside Claude Code), but nothing that it should add appears.

**First, see whether it loaded.** In a terminal session, enter `/plugin` at the Claude Code prompt and read the dim line under the tabs. It shows how many mods are active and what they are called, as in `1 mod active · first-mod`. If your mod isn't named, work through these checks.

**The version may be too old.** Mods are enabled by default, but they have a minimum version, and you should check it in the place where you use them.

- In the terminal, mods need Claude Code v2.1.287 or later. Run `claude --version` in your shell.
- The Claude Desktop app ships its own copy of Claude Code, where mods work from v2.1.286. In a local session in the Code tab, enter `/status` and read the **Claude Code** row.

Update Claude Code or the Desktop app if the number is lower.

**Hooks may be disabled in settings.** With `"disableAllHooks": true` in `~/.claude/settings.json`, every mod you installed is off. Your settings-file hooks and custom status line are off with them, which is a useful clue. Things managed by your organization keep running, and a project settings file can override that `true`.

**A half-working plugin can mislead you.** Seeing the plugin's skills or commands doesn't prove that its mod is running. When `disableAllHooks` or your organization's `allowManagedModsOnly` option stops a mod, the plugin stays installed and Claude Code still loads its skills, commands, agents, and MCP servers.